**Q: Our health organization's IT helpdesk wants the Claude Tag Admin permission for the whole team. Any reason to be picky?**

Yes. In Claude Tag, the Claude app that works in Slack, only an Owner of your Claude organization or a Claude Tag admin can change the **Respond in all channels** switch or an **Enable Claude Tag** switch. Those switches decide where Claude is active, so anyone holding the **Claude Tag Admin** permission can turn Claude on in a channel. Claude Tag isn't covered by Anthropic's Business Associate Agreement, so a healthcare organization should give that permission only to people it trusts to approve a channel as free of protected health information (PHI). The **Allow direct messages** toggle stays out of admins' reach, since only an Owner can change it.